**File source: `"type": "file"` and `file_id`**

`"type": "file"` inside an image block's `source` tells the Claude API to use an image that was uploaded earlier with the Files API. The `file_id` field carries the file ID, the short string that the Files API returned for the stored image, and that ID is sent in place of the image. In this Python block, `uploaded` is the result of the upload call:

```python
{
    "type": "image",
    "source": {"type": "file", "file_id": uploaded.id},
}
```